**Decision guide: reading `doctor` output for an MCP tunnel on Docker Compose (Claude Enterprise)**

After pointing an MCP tunnel stack at an HTTP forward proxy, find out which route the tunnel client really takes to Anthropic. The client's `doctor` command displays it. Change to the deployment directory and run:

```bash
docker compose exec tunnel-client /tunnel-client doctor --config /etc/tunnel-client/config.yaml
```

Read the lines for each of the two `relay.anthropic.com` hostnames, and act on what they show.

| Output | Meaning | Action |
| --- | --- | --- |
| Both hostnames have a `path` line naming the forward proxy and an `auth` line starting with `OK` | The check passes. | Continue. The direct route no longer has to stay open. |
| `path` lines start with `SKIP` | Expected, because `auth` tests the connection. | None. |
| A hostname has no `path` line naming the forward proxy | The check doesn't pass. | Set the client's forward proxy address, drop any matching `NO_PROXY` entry, and apply the change. |
| An `auth` line starts with `FAIL` for the first time | A deployment at Anthropic may have caused a brief failure. | Run the command again. |
| `FAIL` appears on the rerun | The cause needs investigation. | Check the address and the forward proxy settings, and look up the message in the tunnel client errors. |

Whenever the check doesn't pass, halt the migration, correct the cause, and repeat the command. For a stack that was already running, ask the network team to preserve the direct route to Anthropic for as long as this takes.